Subagents and other Claude Code requests made outside the main conversation have a prompt cache lifetime that you can choose, and the key for it is `subagentPromptCacheTtl`. A different choice arises when a safety classifier flags a request, namely whether to pause or to move to another model automatically. That one is set with `switchModelsOnFlag`. Either key can be written in `~/.claude/settings.json`, `.claude/settings.json`, `.claude/settings.local.json` or an organization's managed settings.